**Why only some hooks run in an organization's Claude Code setup**

Inside an organization, you may find that the hooks in your own Claude Code settings files never run, and that a skill you wrote runs without the hooks in its frontmatter. Meanwhile, plugin skills, bundled skills and skills in the managed settings directory keep their frontmatter hooks. This pattern matches a plugin-only lock, in which an administrator restricts hooks, the handlers Claude Code triggers on lifecycle events, to those from plugins and managed settings. The managed setting that applies the lock is `strictPluginOnlyCustomization`.